To learn how a legal team tracks a deal to closing and keeps colleagues informed, Claude puts four questions to M&A users of Anthropic's corporate-legal plugin (claude-for-legal repository). They cover the tool holding the closing checklist (such as Excel, Smartsheet or a deal management tool), the owner of checklist updates, the frequency and channel of deal team briefings, and the difference between what business colleagues really read and what is written for the file. Together they form the closing checklist and deal team briefing step of the cold-start-interview skill's M&A module.